**`UNRECONCILED_IN_LEDGER`**

`UNRECONCILED_IN_LEDGER` is one of five status values on the Reconciliation sheet of the close packet workbook, which the month-end-prep skill in Anthropic's small-business plugin produces. It marks the bank-feed case: the processor payout exists as a ledger line, but that line has not yet been matched to a document. The skill's Close Packet Format Reference describes this as "the usual Xero shape." The status receives a yellow fill.